# Worksheet: what to gather before you enable the Files API on self-hosted Claude Managed Agents

A self-hosted Claude Managed Agents server offers the Files API only after you tell it where to keep file contents. Work through the three parts before you edit the settings file.

## Part A: Which backends are open to you?

- Is `store.backend` set to `postgres`? If not, rule out `azure`, `gcs`, and `s3`, since each of them needs it.
- Do your servers run on more than one host? If so, rule out `directory`, which is for servers on one host.

Write down your choice as the value of `files.store.backend` (`CMA_FILES__STORE__BACKEND`). The setting has no default, and the Files API stays off while it's unset.

## Part B: Which values do you need to collect?

| Backend | Setting | Value to collect |
| --- | --- | --- |
| `azure` | `files.store.azure.account` | The storage account |
| `azure` | `files.store.azure.container` | The container in that account |
| `gcs` | `files.store.gcs.bucket` | The bucket name |
| `s3` | `files.store.s3.bucket` | The bucket name |
| `s3` | `files.store.s3.region` | The bucket's AWS Region |
| `directory` | `files.store.directory.path` | The path of an existing directory |

## Part C: What should you check last?

- For `s3`, find out whether `AWS_REGION` is set. The region is the only value in the table with a default, which is that variable's value. Without the variable, `files.store.s3.region` is required.
- For `directory`, confirm that the directory exists before you enter its path.
- For any backend, keep credentials out of the settings file. The server reads them from environment variables, or from the identity that your cloud attaches to the host.